Dmitri's manager wants a trial of Claude Desktop on a third-party inference provider, using one laptop this week. If it goes well, three hundred machines follow. Dmitri would rather not visit each desk to retype the settings.

The in-app configuration window in Claude Desktop serves both stages with different controls. For the trial, **Apply Changes** writes the configuration to the current device only and relaunches the app into it. This is the single-machine setup path for evaluation and pilots, and it affects no other computer.

For the rollout, the **Export** menu generates deployment artifacts for a fleet. Dmitri distributes what he exports either with MDM (mobile device management) software or with a bootstrap server, a server that supplies the configuration to the app.